**Q: We've got compute to burn. Can't we just throw more agents at the codebase and find more vulnerabilities?**

Teams that tried this hit diminishing returns quickly, according to Anthropic's May 27, 2026 guide "Using LLMs to secure source code". One said sending more agents brought "limiting returns." Another raised the number of focus areas and parallel agents and got "tons of issues", mostly duplicates of each other.

Anthropic recommends three passes. The model first partitions the search space, for example by attack surface, endpoint, or component. Parallel discovery agents then each take partitions, so they don't converge on the same shallow bugs. Last, a system-level pass searches for vulnerabilities with the partition-level findings as context.